**Per-signal OTLP variables in Claude Code**

`OTEL_EXPORTER_OTLP_METRICS_ENDPOINT` and `OTEL_EXPORTER_OTLP_LOGS_ENDPOINT`, each with a matching `_PROTOCOL` variable, let Claude Code send metrics and logs to different endpoints or backends over OTLP, the OpenTelemetry protocol. Telemetry must be enabled and both exporters set to `otlp`:

```bash
export CLAUDE_CODE_ENABLE_TELEMETRY=1
export OTEL_METRICS_EXPORTER=otlp
export OTEL_LOGS_EXPORTER=otlp
export OTEL_EXPORTER_OTLP_METRICS_PROTOCOL=http/protobuf
export OTEL_EXPORTER_OTLP_METRICS_ENDPOINT=http://metrics.example.com:4318/v1/metrics
export OTEL_EXPORTER_OTLP_LOGS_PROTOCOL=grpc
export OTEL_EXPORTER_OTLP_LOGS_ENDPOINT=http://logs.example.com:4317
```

Terminal sessions whose collector comes from the Enterprise Admin Console don't follow endpoint or protocol variables.